**Worked example: a purchase with Claude Duet**

Suppose a user asks Claude Duet, Anthropic's agent that works on their behalf, to buy an item from an online shop.

**Step 1: the agent stops.** Paying is one of the actions for which Claude Duet is designed to pause. For such actions it shows what it will do, the destination and the content, and for a message that includes every recipient. It then waits. Because the approval card is located outside the model, text on the shop's page can't answer it, and neither can anything else the agent reads.

**Step 2: the user approves.** Claude Duet pays with a one-time card from a wallet like Link from Stripe. The card is limited to that merchant and that amount. The user sees the item and the total and approves the purchase in their Link app. When payment is made this way, the real card number isn't shared.

**Step 3: a repeat order.** The user buys the same item again later. Earlier approvals don't remove the step, since paying or sending money isn't covered by a "don't ask me again" rule however many times it has been approved. Deleting an order and creating an account are treated the same way.

**A variation.** The user types a full card number into a message and asks Claude Duet to send it on. Full card and bank account numbers belong to the "Never share" tier of Claude Duet's automated message checks, along with information like sign-in credentials and government ID numbers. The agent can come across such details in an email or in a message from the user, and it is instructed never to share them with anyone, even when the user asks.